**Signing in to AWS SSO again automatically after expiry**

To have the AWS SSO sign-in repeat on its own whenever credentials lapse while you use Claude Code with Amazon Bedrock, add two things to the Claude Code settings file: the active profile and the login command. For a profile named `myprofile`, the JSON looks like this:

```json
{
  "awsAuthRefresh": "aws sso login --profile myprofile",
  "env": {
    "AWS_PROFILE": "myprofile"
  }
}
```

The `env` block selects the profile through `AWS_PROFILE`. The login command, which Claude Code runs only for expired credentials, is the value of `awsAuthRefresh`.